**My understanding is that files can only be mounted when a Managed Agents session is created. Do I really need a new session just to hand the agent one more file (Java SDK)?**

No, an open Claude Managed Agents session can take additional files. The Anthropic Java SDK exposes this through the beta call `client.beta().sessions().resources().add`. Pass the session ID first, then a `ResourceAddParams` from `com.anthropic.models.beta.sessions.resources` that wraps the file's parameters:

```java
import com.anthropic.models.beta.sessions.BetaManagedAgentsFileResourceParams;
import com.anthropic.models.beta.sessions.resources.ResourceAddParams;

var resource = client.beta().sessions().resources().add(session.id(), ResourceAddParams.builder()
    .betaManagedAgentsFileResourceParams(BetaManagedAgentsFileResourceParams.builder()
        .fileId(file.id())
        .build())
    .build());
```

The `file.id()` value comes from an earlier `client.beta().files().upload` call. Note the wrapping method's name, `betaManagedAgentsFileResourceParams`, which differs from the `addResource` method used at session creation.